An inpatient coder has an operative note for a laparoscopic appendectomy and is about to search for the procedure using the surgeon's own words. With Claude's ICD-10 connector, a different wording is the right one. ICD-10-PCS, the inpatient procedure code set, uses standardized terminology rather than common procedure names, so procedure searches with the `search_codes` tool should use anatomical terms and root operations, such as "appendix" or "resection". For laparoscopic procedures, the term to search is "percutaneous endoscopic". He therefore asks Claude: "What ICD-10-PCS codes exist for laparoscopic appendectomy? Search procedures for 'appendix' and 'percutaneous endoscopic'". Diagnoses are different: `search_codes` finds those by disease name or medical terminology, such as "diabetes" or "breast cancer".